To let people export their Claude Desktop on third-party (3P) data and import it on another device, an administrator working in the Enterprise Admin Console opens the **Capabilities** page and finds **Claude.ai data import**. Neither capability is on until it is enabled there, and a per-group permission policy limits access to selected users. The switches to turn on are named **Enable import** and **Enable export for import on another device**.